**Drilling in chat without switching apps**

A student who is already in a chat with Claude may want to run through some cards without opening another app. That is the use case, and it is not meant to displace Anki: anyone who already studies with flashcards regularly is told to keep that habit. Replacing Anki appears on the list of things that the flashcards skill, part of Anthropic's claude-for-legal law-student plugin, says it does not do.